**Q: How does the verify step see which business rules my tests cover? And why does everything say "named, not run"?**

For rewrites and reimagines, the code-modernization plugin's `modernize-verify` command for Claude Code runs a tracing script to see which business rules the tests name, with `$system` being the system name:

```
python3 "${CLAUDE_PLUGIN_ROOT}/scripts/trace_rules.py" $system --module <module>
```

Before the tests have been re-run from clean, nothing has executed, so any rule a test names reads "named, not run". Once the tests have been re-run, the command adds `--results <the module's result folder>` so the script can see the results. Claude reads the output to learn where the gaps are and is told not to fix them at this step.